**Q: Claude Code picks up AGENTS.md automatically when there's no CLAUDE.md. That's adjustable somewhere in settings, isn't it?**

Yes, it is adjustable. Open `/config` in Claude Code and look under Project instructions, which is where you change how Claude Code handles this. By default, when a project contains no CLAUDE.md file, Claude Code reads AGENTS.md in its place, so projects that keep their instructions there work without changes. The Project instructions entry is the place to go if you want something other than that default. Reading AGENTS.md this way requires Claude Code 2.1.277 or later, and some setups, such as Amazon Bedrock or running with telemetry off, require 2.1.281 or later.